**Q: The Frontend Design plugin's README has the full guide to prompting for good frontend design, right?**

Not the detailed guide. The README of Anthropic's Frontend Design plugin, in the `claude-plugins-official` repository, offers three example prompts and then sends readers elsewhere "for detailed guidance on prompting for high-quality frontend design." The resource it names is the Frontend Aesthetics Cookbook, a notebook in a separate GitHub repository, anthropics/claude-cookbooks, at the path `coding/prompting_for_frontend_aesthetics.ipynb`. The link given is:

https://github.com/anthropics/claude-cookbooks/blob/main/coding/prompting_for_frontend_aesthetics.ipynb